**Check the release before repairing a Beta tunnel**

On a release earlier than 3.0.0, some MCP tunnels fall outside the Claude Enterprise setup repair steps, and their operators either follow the upgrade from research preview or contact their Anthropic account team. From 3.0.0 onward, the steps apply to them. To tell whether this limit concerns you, look at the tunnel's page in claude.ai. **Beta token**, a **Beta** badge or an absent **Connect tokens** section each marks a research preview tunnel.